Three separate needs around shell commands map to three Claude Code keys. Picking PowerShell or Bash for commands typed after `!` is done with `defaultShell`. Adjusting the amount of output from a successful command that reaches Claude inline is done with `bashOutputMaxChars`. Keeping a record, in every permission mode, of the files that changed during a Bash command is done with `bashEditDiffEnabled`. The first two are accepted in all four settings files, while the third fits only `~/.claude/settings.json` or managed settings.